**Q:** Reviewing a pull request that adds the Claude OAuth buttons. What attributes should the logo have so I can check it against Anthropic's sample?

**A:** Both buttons in Claude Platform OAuth (beta), sign-in and Linked billing, carry the same logo: an SVG written inline in the anchor, ahead of the words. Compare these values:

- `viewBox="0 0 24 24"`
- `width="20"` and `height="20"`
- `aria-hidden="true"`
- a path whose fill is `#D97757`

```html
<svg xmlns="http://www.w3.org/2000/svg" viewBox="0 0 24 24" width="20" height="20" aria-hidden="true">
  <path fill="#D97757" d="..."/> <!-- path data shortened -->
</svg>
```

The 24 and the 20 are both correct: 24 appears in `viewBox`, 20 in `width` and `height`. Check also that the label follows the closing `</svg>` tag.